**Readable app names in Zapier confirmations**

A confirmation shown to a business owner should say "Gmail," not a raw API ID like `GoogleMailV2CLIAPI`. To get that, the build-connector skill in Anthropic's small-business plugin supplies `app_display_name` whenever it switches on a Zapier action. The value travels alongside the app's `selected_api` identifier and the one particular action selected earlier to fit the scope, all in a call to `enable_zapier_action`.